A supervising attorney asks what happens when the firm's research database turns up almost nothing on a regulator's new guidance. Her concern is that the drafting tool might quietly fill the hole from memory.

The privacy-legal plugin's reg-gap-analysis skill, published in Anthropic's claude-for-legal repository, has a rule for this named "No silent supplement." It applies when a query to the configured legal research tool, which may be Westlaw, regulator databases or a firm platform, returns few or no results for a regulation, guidance document or enforcement action.

In that case the skill tells Claude to report what was found and stop. Claude is told not to fill the gap from web search or model knowledge without asking first. The reason is that web results and model knowledge are lower-confidence sources, and under the rule a lawyer decides whether to accept them.